**The TLS rule on a customer-held EFS bucket is only there for Anthropic's traffic, right? Our internal scripts are exempt?**

They aren't exempt. The `RequireTls` statement in the Enterprise Frontier Safeguards (EFS) bucket policy names `"*"` as its principal, so it binds every caller, yours included. It denies every S3 action (`s3:*`) on the bucket and on the objects in it whenever `aws:SecureTransport` is `"false"`:

```yaml
- Sid: RequireTls
  Effect: Deny
  Principal: "*"
  Action: "s3:*"
  Resource:
    - Fn::Sub: "${RetentionBucket.Arn}"
    - Fn::Sub: "${RetentionBucket.Arn}/*"
  Condition:
    Bool:
      aws:SecureTransport: "false"
```

A script that lists the bucket or downloads a transcript without TLS is therefore refused. Fix the script so that it uses TLS. The bucket policy isn't meant to be edited after the CloudFormation stack is deployed.